The `market-researcher` managed-agent template lives in Anthropic's GitHub repository anthropics/financial-services, in the directory `managed-agent-cookbooks/market-researcher`. It is a Claude Managed Agent template that takes a sector or theme as its input and carries it through five stages in order: an industry overview, a competitive landscape, peer comps (a comparison of comparable companies), an ideas shortlist, and finally a research note.